Claude Code managed settings can affect Claude's built-in browser, the browser in the side panel of the Claude desktop app. Two of these managed settings can restrict the built-in browser or turn it off. They exist in addition to the **Built-in browser** setting that an Owner or Primary Owner of a Team or Enterprise organization changes in **Organization settings > Capabilities**.